**Q: If `/written-consent` in the corporate-legal plugin gives me a clean-looking draft for a merger approval, can I assume outside counsel isn't needed?**

No. The scope warning of this skill, from Anthropic's anthropics/claude-for-legal repository, states that for major one-off actions "outside counsel review is prudent regardless of what this skill produces." A merger falls squarely in that group. The warning lists:

- M&A transactions, meaning asset purchases, stock purchases, mergers and investments
- financing rounds
- equity issuances to new investors
- change-of-control provisions
- dissolution or winding down
- material real estate transactions
- any action that will be scrutinized in a subsequent due diligence process

The skill is designed for day-to-day consents that have direct precedents in the user's repository or seed documents.